A person who isn't fluent in a coding language and doesn't know how to use an integrated development environment (IDE) can still create functional features with Claude Code, according to Michael Segner's August 20, 2026 article "The Claude Code guide for startups." Because agentic coding lowers the barrier to entry in this way, whoever understands the problem can deliver the first version of its fix. The guide makes this its first principle and calls it "Everyone ships."